**Does a PDF skill require creating an agent or a session?**

No. A developer who wants Anthropic's `pdf` skill in an ordinary Claude Messages API call can skip `client.beta.agents`, `sessions` and `environments`, because those belong to Managed Agents, which is a different surface. On the Messages API, the request includes the code execution tool and names the desired Agent Skills (bundles of instructions and files that Claude loads when relevant) in the `container` parameter.